Jamf's self-evaluation skill in Claude Cowork changed how engineers experience their reviews, according to Nick Benyo, a Software Engineer at the company. Before it existed, he said, engineers either rushed through the self-evaluation or were overwhelmed and avoided filling it out entirely. The results were inconsistent, and managers had to work with whatever they got. Benyo told Anthropic that with the skill, an engineer walks away feeling like they had a real conversation instead of the awkward self-promotion of a self-evaluation.